**Code review: a templated resource in the MCP Python SDK**

The change under review adds a resource to a Model Context Protocol (MCP) server so that clients can read a single document. `docs` maps document IDs to their contents.

```python
@mcp.resource(
    "docs://documents/{doc_id}",
    mime_type="text/plain"
)
def fetch_doc(doc_id: str) -> str:
    if doc_id not in docs:
        raise ValueError(f"Doc with id {doc_id} not found")
    return docs[doc_id]
```

**URI and signature.** The URI contains a parameter, which makes this a templated resource. The function has no URI-parsing code, and it needs none. The Python SDK extracts parameters from the requested URI and passes them in as keyword arguments. Because the names in the template become the function's arguments, `{doc_id}` in the URI pairs correctly with `doc_id` in the signature.

**Unknown IDs.** The function checks membership in `docs` first and raises a `ValueError` whose message names the missing ID.

**MIME type.** The `mime_type` parameter is a hint that tells clients what kind of data is coming back. This function returns plain text content, so `text/plain` is the right value. A resource is not limited to strings: it may return JSON, binary or any other type of data. Structured JSON would be labeled `application/json`, and other formats can use any valid MIME type.

**Return value.** The author asked whether a future resource that returns a list should build a JSON string before returning. It doesn't have to. The MCP Python SDK serializes what resource functions return, so the function can return the list itself.

Approved as written.